Kenji tests an MCP client and needs a realistic fixture: a server asking the client's model a question while offering it a function to call.

That is a tool-enabled request in Model Context Protocol sampling, the feature through which servers request LLM generations via clients:

```json
{
  "method": "sampling/createMessage",
  "params": {
    "messages": [{"role": "user", "content": {"type": "text", "text": "What's the weather like in Paris and London?"}}],
    "tools": [{"name": "get_weather", "description": "Get current weather for a city", "inputSchema": {"type": "object", "properties": {"city": {"type": "string", "description": "City name"}}, "required": ["city"]}}],
    "toolChoice": {"mode": "auto"},
    "maxTokens": 1000
  }
}
```

`toolChoice` is an object with a `mode` field. It is optional, so Kenji adds a second fixture without it. His client must declare `sampling.tools` to receive either. Sampling is deprecated as of protocol version `2026-07-28`: new implementations SHOULD NOT adopt it, and existing ones SHOULD migrate to LLM provider APIs directly.